**`isInitialized()`**

`isInitialized()` is the check that a React Native app using the Zoom Meeting SDK performs before meeting actions. The Zoom plugin for Claude, a partner-built plugin in the anthropics/knowledge-work-plugins repository, places it third in its recommended runtime flow. It follows the one-time `initSDK` call and precedes the step where the user picks `joinMeeting` as a participant or `startMeeting` as a host.